`Anthropic.Mcp` switches from the MIT License to the Apache License 2.0 in its own 1.0.0 release, as do `Anthropic.Bedrock`, `Anthropic.Vertex`, `Anthropic.Foundry`, `Anthropic.Aws`, and `Anthropic.GoogleCloud`. These Claude C# packages are versioned apart from the main `Anthropic` package, which changes license at 13.0.0, its first version for Claude API version `2026-10-21`. The relicensing itself requires no code changes.